In step 2, the `inspection-to-capa` skill of Claude for Manufacturing tells Claude to write the nonconformance report (NCR) against a cited requirement, stating quantity and location. If no requirement can be found, the instruction is to block and never to invent one. The skill also has Claude address all five containment locations, recording a zero quantity where that applies, on the reasoning that a location left out reads as "none there" rather than "not checked."